A security reviewer hired by an online vinyl-record shop reads its NextAuth.js v4 configuration. The Claude login has a hand-written function for exchanging the code, and the team assumes that the library still verifies everything around it.

That assumption is unsafe. In a Sign in with Claude (beta) integration, replacing an authentication library's token request with custom code might make the library skip the checks of two steps, and NextAuth.js v4 does skip them:

- **Step 2:** checking `state` and `iss` on the callback that `auth.claude.com` sends through the browser.
- **Step 4:** validating the ID token, including its signature.

The shop has to make those checks in its own code: verify `state` and `iss` before exchanging the code, then validate the ID token before creating or linking an account. Other libraries might act the same way once their token request is swapped, so confirm that both sets of checks still run.